The finance team at a manufacturer asks Ingrid to split the cost of Claude for Office usage by internal application. The company routes the add-in through its own LLM gateway, which can allocate cost from a tag on each request.

Ingrid returns `inference_headers` from the bootstrap endpoint, the admin-hosted service that supplies per-user config:

```json
"inference_headers": { "x-application-id": "app123" }
```

The add-in attaches these extra HTTP headers to every request it sends to `gateway_url` and treats them as opaque pass-through. Accounting tags for cost allocation are the typical use. The key applies only to gateway deployments; direct cloud connections ignore it.

Some names are reserved and dropped, per the `claude-for-msft-365-install` bootstrap command: `Authorization`, `x-api-key`, `Content-Type`, `Host`, `Content-Length`, `User-Agent`, `Cookie`, and any `anthropic-*`, `x-amz-*` or `x-goog-*` header. Ingrid's `x-application-id` isn't on that list, so it reaches the gateway.